# A tour of the `ship-your-first-managed-agent` directory

The "Ship Your First Managed Agent" workshop lives in Anthropic's anthropics/cwc-workshops repository and builds an SRE agent team on Claude Managed Agents in four parts. These are the files that matter most.

```
agent.py            the stubs Claude Code fills in
check.py            headless check of each part against the live API
cleanup.py          removes your cloud resources
CLAUDE.md           instructions Claude Code reads
AGENTS.md           the same instructions, for other coding agents
skills/             incident-triage-runbook, postmortem-report
state.py            your handle and saved resource IDs
solutions/agent.py  reference implementation
```

Claude Code does the writing in `agent.py`, guided by `CLAUDE.md`. Other coding agents find the same instructions in `AGENTS.md`. To compare a result with a finished version, open `solutions/agent.py`.

Of the two skills, `postmortem-report` is attached second, in Part 4. That part covers file output and takes about 10 minutes. The prompt `let it write a postmortem PDF` leads Claude Code to attach the skill and implement the download. Once the user asks the agent "Write the postmortem PDF.", a download button shows up under the dashboard chat.

The app records the IDs of the resources it creates in `.sre-state.json` and reuses them, which is why restarting creates nothing new. That file also sets the reach of `python cleanup.py`, which removes only what the user's own state file lists. The README suggests a `--dry-run` first.

Dependencies are pinned in `requirements.txt` to the versions the workshop was tested with, `anthropic==0.116.0` and `streamlit==1.46.1`. The licence is Apache 2.0.